**Years of synchronous Claude calls taught me to handle `pause_turn`. Batches hold no connection open, so that branch is dead code there, right?**

Keep the branch. You are right about the mechanism: because the Message Batches API has no open connection to maintain, its server-side agentic loop (the loop that executes server tools such as web search and code execution) can run more iterations in one turn than a synchronous Messages API request can. More iterations does not mean unlimited, though. A batch result can still arrive with `stop_reason: "pause_turn"`, and that value tells you the turn did not complete. You can continue such a turn by submitting the paused assistant content in a follow-up request.